**Q: What do I pip install to run the Claude Cookbook notebook on memory and context management?**

A: You have two options, and both are `%pip` commands run inside a cell of the Python notebook (published May 22, 2025). The direct install names the three packages itself:

```python
%pip install -q anthropic python-dotenv ipykernel
```

The alternative reads the dependency list from the requirements file:

```python
%pip install -q -r requirements.txt
```

In the notebook's install cell, the direct install is the active line and the `requirements.txt` line is commented out, so uncomment it if you prefer that route. The `anthropic` package supplies the Python SDK client (`from anthropic import Anthropic`), and `python-dotenv` supplies `load_dotenv()`, which the notebook uses to load your environment variables.